`ToolTextEditor20250728` is the typed builder that the Java SDK exposes for the Claude API's text editor tool. It lives in the package `com.anthropic.models.messages` and corresponds to the tool whose `type` is `text_editor_20250728` and whose `name` is `str_replace_based_edit_tool`. The other statically typed SDKs follow the same naming pattern for their own text editor class.